**Seeing when a user changes whether Claude can search their past chats**

Whether Claude may search and reference a person's earlier chats is a personal setting, and Anthropic's Compliance API records a change to it when it is saved for one organization. The record appears in `GET /v1/compliance/activities` inside a `claude_user_settings_updated` activity naming that organization. If `previous_value` or `current_value` is null or absent, the user has stored neither on nor off there and a default governs. Even a value of true doesn't prove access, since the feature can remain unavailable in that organization. The `updates` entry has the type `past_chat_search_enabled`.